**Code review: an authorization server for sign-up from a Claude connector**

This review covers a server that handles sign-up from your connector, the feature in which Claude's dialog box offers **Continue with Claude** or **Use a different login**. Signing in with Claude is in beta. The server sends these response headers on its login pages:

```http
Set-Cookie: session=abc123; SameSite=Strict
Content-Security-Policy: form-action 'self'
```

**Comment 1, the cookie.** Testers report that Claude's request is gone when the person returns to the server. A session cookie with `SameSite=Strict` is a known cause, so switch it to `SameSite=Lax`. Also check whether the server resets the session at login. If it does, carry Claude's request over to the new session.

**Comment 2, the policy.** A `form-action` directive can block the redirect, leaving the browser on your page after a form post. Add `https://auth.claude.com` and the origin of Claude's `redirect_uri`. In the revision, replace the placeholder with that origin:

```http
Set-Cookie: session=abc123; SameSite=Lax
Content-Security-Policy: form-action 'self' https://auth.claude.com <origin-of-redirect_uri>
```

**Comment 3, identical options.** The author notes that both choices in the dialog box behave alike. Rule out causes in this order before changing code. First, log out of the product and retry, since a logged-in browser might be sent straight to the permission screen for either option. Second, look at the authorization URL: if it carries its own `idp_hint` value, Claude doesn't add `idp_hint=claude`, and Anthropic support should be told that the URL has its own value. Third, inspect the code that handles `idp_hint`, because the server may not be reading the parameter.